For a message from the agent's Python code to show up in CloudWatch, it has to go through the `logging` module, for example with `logger.info()`. Output from that module is the only kind OTEL auto-instrumentation picks up, which leaves `print()` calls invisible. This lesson is recorded in the CLAUDE.md of the riv2025-long-horizon-coding-agent-demo, the archived project that ran an autonomous coding agent on AWS Bedrock AgentCore for re:Invent 2025.